**Q: What's this `resultType` field, and what should my MCP client do if it's missing?**

It tells you whether a result is final or interim. Since Model Context Protocol (MCP) specification revision 2026-07-28 (SEP-2322), every result carries `resultType` as a required field with one of two values. An ordinary result uses `"complete"`. An interim result of a multi round-trip request, where the server needs more information and the client supplies it by retrying the original request, uses `"input_required"`.

Servers on earlier protocol revisions may omit the field. Your client MUST treat such results as `"complete"`, so don't reject a result from an earlier-protocol server just because `resultType` is absent.